Justin Spahr-Summers co-invented the Model Context Protocol (MCP) and is not among its current Lead Maintainers, the project's final decision makers; his title is Lead Maintainer Emeritus. Three other people, Basil Hosmer, Che Liu and Nick Aldridge, are likewise absent from the current Core Maintainer list and are recognized as Core Maintainers Emeritus. Together the four make up MCP's Emeritus group.